The "If You See X, Do Y" quick reference in the Zoom plugin's Windows Meeting SDK troubleshooting guide pairs four compile errors with fixes. A `uint32_t` error calls for `#include <cstdint>` after `<windows.h>`:

```cpp
#include <windows.h>
#include <cstdint>
```

An `AudioType` error is resolved by including `meeting_audio_interface.h` before `meeting_participants_ctrl_interface.h`. For a `YUVRawDataI420` error, the header to include is `zoom_sdk_raw_data_def.h`. An abstract class error goes away once ALL virtual methods are implemented.